Forest Canopy, a theme in the theme-factory skill of Anthropic's anthropics/skills GitHub repository, specifies two fonts for its typography. Headers use FreeSerif Bold, and body text uses FreeSans. Both choices appear under the Typography heading of `skills/theme-factory/themes/forest-canopy.md`, next to the theme's palette of earth tones inspired by dense forest environments.